Perceived latency is the wait that users of a product actually feel, and the Claude Cookbook on latency optimization advises designing Claude API applications around it. Which wait counts depends on the shape of the product. For some users it is the time until anything appears (time to first token), and for others it is the time until the full answer is done (time to last token). Speeding up one of these can slow down the other.